**Qlane tested my pull request and something failed. Can the Claude plugin show me what went wrong and help me find where it lives in my code?**

Yes, that is the purpose of the `bugs` component in the Qlane plugin for Claude. As the plugin's marketplace listing describes it, `bugs` shows what Qlane found on a pull request or on a recent test run. The report covers defects, failing cases and blocked cases, along with the steps to reproduce them and their evidence. After presenting those findings, the component locates the likely cause in the repository. The listing says "likely cause," so the location is a probable explanation for the problem.